Computer science student Felix uses Claude Code for his capstone project, but only for the code itself. He loses evenings getting the project running on a new laptop, his git history is a column of messages reading "fix stuff", and he squints at failing test output without knowing where to begin.

Claude Code can handle routine development tasks beyond writing code, and all three of his chores qualify. Felix can ask it to set up the project environment and install the dependencies on the new laptop. When a piece of work is finished, he can ask it to stage and commit the changes with a descriptive commit message. He can also have it run the test suite and interpret the results, so that he gets a reading of the failures along with the raw output.